**I got a 503 `registration_pending`. Was my plugin upload lost?**

*I've always read a 503 as "nothing happened." This one came from uploading a new plugin version for our Claude Enterprise org.*

With this error code, something did happen. When Create Plugin Version (`POST /v1/organizations/plugins/{plugin_id}/versions`) in the Claude Plugins API answers 503 with `error_code` `registration_pending`, the version has been stored but isn't usable yet. A later version create on the same Plugin completes it. Have your error handling look at `error.details.error_code` in the response body, so that it treats this case as stored but pending and doesn't log it as a discarded upload.